Half of the laptops in Gareth's fleet haven't been upgraded in a while. He allowed the Ubuntu update hosts on port 443, yet the firewall logs blocked port 80 requests from older machines, plus requests to a host called `deb.nodesource.com`.

Older versions of Claude Desktop on third-party (3P) differ in how the virtual machine for tasks, which runs their shell commands, checks for updates. Before Claude Desktop 19.9903.0, it reaches `archive.ubuntu.com`, `security.ubuntu.com`, and `ports.ubuntu.com` over HTTP on port 80 instead of HTTPS on port 443. Before Claude Desktop 19.28495.1, it also checks `deb.nodesource.com` over HTTPS, port 443, for the Node.js package list.

For devices on those versions, Gareth allows the matching ports and the extra host on the perimeter firewall. The requests connect directly from the device and don't use the proxy.